`thinking_tokens`, nested under `output_tokens_details` in the `usage` data of a Claude API response, meters thinking spend directly. Its full path is:

```
usage.output_tokens_details.thinking_tokens
```

A cost profile that has this value in its logs can report thinking-token spend as a measurement and has no need to guess it. The condition is that the response carries the field, so an analysis should check that it is present before relying on it.